**Q: I keep guessing at field names on Linear objects and getting them wrong. Can the API just tell me what fields a type has?**

It can, through schema introspection, which is GraphQL's way of querying the API about its own types. The Linear reference in the `linear-api` skill of Anthropic's claude-tag-plugins repository gives this example for the `Issue` type:

```graphql
{ __type(name: "Issue") { fields { name type { name kind ofType { name } } } } }
```

The query asks for every field on `Issue`, returning each field's `name` along with its type's `name`, `kind` and `ofType` name. It works for any type in the Linear GraphQL API, so you can replace `"Issue"` with another type name, such as `"Project"`, and send it to `https://api.linear.app/graphql`.